**How should my onboarding job treat `pending` versus `rejected` on an EFS profile?**

*I'm automating customer onboarding for Enterprise Frontier Safeguards on Claude Models on Google Cloud (Google managed), and I want to know when to retry.*

Retry on `pending`; it means you should check again later. Stop on `rejected`, because that end customer can't use Enterprise Frontier Safeguards (EFS). Send requests only after the status reads `active`. The field is `programs.efs.status` on the customer's user profile (`Programs.Efs.Status` in the C# and Go SDKs), and in Python you fetch it with the profile's `uprof_` ID:

```python
client = anthropic.Anthropic()

profile = client.user_profiles.retrieve(profile_id)

print(profile.programs)
```

EFS is in beta, which Google Cloud labels Preview.